**Should my retry logic treat async tool failures from the Messages API as something Claude did wrong mid-response?**

No, these failures happen earlier than that. A request that misuses async tools (the wait tool, results marked as running, or later results for the same call) is refused with a 400 `invalid_request_error`, and the API returns it before calling Claude. The request itself needs correcting. Handle one more status if you use message threads: there, a request that sends a result can also fail with a 404 whose error is `thread_not_found`. Batch processing behaves differently, since it doesn't support async tools and reports an `errored` result.